A design director is planning next quarter's schedule and wonders whether her non-engineering staff could move faster with AI feedback on their work. Solvely.ai, the company behind a Claude-powered learning platform, saw gains among exactly those roles. Its product managers and designers reported that tasks that took five days were now completed in one or two. According to Anthropic's case study on Solvely, this allowed rapid iteration using Claude's feedback. The figure comes from the product managers and designers themselves, and it is one of the efficiency gains that Solvely's development team experienced. The director can cite it as their reported result: five days of work reduced to one or two.